# Decision guide: reading and changing Claude Tag Bundle Domains and Bundle Targets

In the beta Claude Tag organization API, a Bundle Domain allows or blocks requests for sessions that can use a Bundle, and a Bundle Target records a Bundle's attachment to a Slack channel or workspace. The questions below point to the right endpoint.

**Do you need every host the Bundle allows or blocks?** Call List Bundle Domains, which orders results newest first by `created_at`:

```
GET /v1/organizations/claude_tag/bundles/{bundle_id}/domains
```

**Do you need a single rule?** Get Bundle Domain returns one, at the same path with `/{domain_id}` appended.

**Should a rule change while keeping its identifier?** Use Update Bundle Domain, `POST /v1/organizations/claude_tag/bundles/{bundle_id}/domains/{domain_id}`. Send only what changes, because fields left out are unchanged, and the same holds inside `match`. The exception is `action`: changing it requires sending `ports`, `methods`, and `path_patterns` in the same request.

**Should a Bundle come off a Slack channel or workspace?** Use Detach Bundle:

```
DELETE /v1/organizations/claude_tag/bundles/{bundle_id}/targets/{target_id}
```

Repeating the detach returns 404.

**Do you want to look at one attachment?** Get Bundle Target, `GET /v1/organizations/claude_tag/bundles/{bundle_id}/targets/{target_id}`, returns it. Two conditions produce a 404 from this call. The Bundle Target may have been detached, or `target_id` may identify a Bundle Target that belongs to another Bundle, so a 404 is a reason to check that the `bundle_id` and `target_id` belong together.